**`disableBypassPermissionsMode` in Code sessions**

`disableBypassPermissionsMode` is a Claude Desktop on 3P (third-party) configuration key that removes bypass permissions mode from Code sessions. It requires Claude Desktop 1.46388.1 or later. With the key in effect, the app stops offering the mode, and a session that requests it starts in a stricter permission mode instead. This works independent of Claude Code managed-settings precedence. A separately deployed Claude Code managed-settings file removes the mode as well when it sets `permissions.disableBypassPermissionsMode` to `"disable"`.